A freelance consultant loses track of conversations in Zoom Team Chat. He wants to build a personal morning digest showing his recent messages, the threads he is in, what he bookmarked and what he has queued to send later. Nothing needs to be changed, only viewed.

The permission he needs is the classic OAuth scope `chat_message:read`, described in the Zoom plugin's oauth reference (anthropics/knowledge-work-plugins) as "View current user's team chat messages". It applies to the current user, which matches a personal tool. Its eight associated APIs are Get a message, Get a forwarded message, Retrieve a thread, List user's chat messages, List a user's chat sessions, List reminders, List bookmarks and List scheduled messages. He requests that scope on his Zoom app and builds the digest from those calls.